**Similar, unrelated or opposite: one number from -1 to 1**

Two embeddings compared in a Claude RAG (retrieval-augmented generation) system can be nearly alike, unrelated, or completely opposite, and a single score expresses which. Very similar embeddings land near 1. Unrelated ones, whose vectors are perpendicular, land near 0, while opposites land near -1. No result falls outside the range of -1 to 1. The score with this scale is cosine similarity, so a result such as 0.983 signals a much closer match than 0.398.